Questions about submitting drug and biologics applications split into two kinds: the standards for filing electronically and the structure of the Common Technical Document (CTD). For the first, Claude is directed to the FDA's electronic Common Technical Document format, known as eCTD. For the second, it is directed to the FDA's CTD organization guidance. Both links are found under Submission in the research reference of the clinical-trial-protocol skill, which Anthropic publishes in anthropics/healthcare.